**Letting GitHub Actions workflows act as an Anthropic service account**

A team that wants its GitHub Actions workflows to act as a service account in its Anthropic organization can set this up with Terraform. One ready-made configuration creates that service account together with a workspace, and running it calls for an `org:admin` profile. The configuration is the `federated-ci` example of the Anthropic Terraform provider, kept in the Organization group of examples in the repository anthropics/terraform-provider-anthropic.